**`ant beta:sessions archive`**

This `ant` CLI command archives a Claude Managed Agents session identified by its ID, shown here in the shell variable `SID`:

```sh
ant beta:sessions archive --session-id "$SID"
```

After the command runs, the session is read-only. Archiving is not reversible, so it should be used only on sessions that need no further changes. The session object carries a related field, `archived_at`, a string holding an ISO 8601 timestamp that is nullable.